**Chat, one-time handoff, or scheduled task: three ways of working compared**

Anthropic's "Cowork for Nonprofits" webinar touches on three ways that a nonprofit team can work with Claude.

**Chatting with Claude.** Conversation is the point of comparison. Among the things the webinar covers is when to hand a job to Cowork rather than chat with Claude, along with which kinds of nonprofit work suit Cowork.

**Handing a job to Cowork once.** In Anthropic's description, Cowork is Claude that a person can hand work off to as well as chat with. The person describes the need and points Cowork at the source material, and what comes back is a finished output. For this mode, the webinar teaches how to prepare a job that Cowork can complete on its own. It addresses which files Cowork should receive, how the deliverable should be described, and how the user checks the work.

**Scheduling the job.** Scheduled tasks in Cowork take a build that was done once and make it recur. Anthropic's webinar page says this is how "board packets, funder updates, and monthly reports assemble themselves."

A monthly report shows how the second and third modes relate. The first build is a one-time handoff, in which the team supplies files, describes the report and checks the result. A scheduled task then turns that same build into a recurring one.